**`CountTokens` on `client.Messages` (Claude API, C# SDK)**

`CountTokens` is an asynchronous method on the non-beta `client.Messages` path of an `AnthropicClient`. It measures how large an input is, in tokens, so that the size is known ahead of the real request. The argument is a `MessageCountTokensParams` that names a model and lists the messages. Awaiting the call yields a `MessageTokensCount`, and its `InputTokens` property can be stored in a `long`.

```csharp
MessageTokensCount result = await client.Messages.CountTokens(new MessageCountTokensParams {
    Model = "claude-opus-5-6",
    Messages = [new UserMessageParam { Content = "Hello" }],
});
long tokens = result.InputTokens;
```